A nightly sweep script written by Elif, a platform engineer, loops over a saved list of job IDs and sends a stop request to each. Some requests go through quietly even when repeated, while others come back with a 400 and crash the loop.

Both outcomes are expected behavior of Cancel a Dream, `POST /v1/dreams/{dream_id}/cancel`, in the Claude API's Dreams API (research preview). A dream is an asynchronous job that reorganizes a memory store, and the result of a cancel depends on its status:

- `pending` or `running`: the dream is stopped.
- `canceled`: the dream is returned unchanged.
- `completed` or `failed`: the request returns a 400 error.

Repeating a cancel on an already canceled dream alters nothing. Elif's loop needs to catch the 400 for dreams that finished or failed, then move to the next ID.